**The zoom-mcp skill's two retrieval paths**

The zoom-mcp skill, part of the partner-built Zoom plugin in Anthropic's knowledge-work-plugins repository, splits transcript and summary retrieval through the Zoom MCP server into two paths. Path 1 is semantic search and meeting assets: it calls `search_meetings` and then `get_meeting_assets`. Path 2 is recording-oriented retrieval: it calls `recordings_list` and then `get_recording_resource`. Each path has two steps, a lookup followed by a fetch for a specific meeting.